**We blocked external browsing in Claude Desktop with a policy on our laptops. If someone allows it in the admin console, does it come back on?**

No. A feature turned off in a computer's highest-ranked MDM policy or managed settings file stays off on that computer, even when server-managed settings (pushed from the admin console) allow it or leave the key unset. Four Claude Desktop keys behave this way:

- `browserExternalPageTools`, `disableMobileSimulatorTools`, and `disableBrowserExternalNavigation`, on Claude Desktop v4.4212.0 or later
- `disableRemotePreviewScripts`, on v5.1231.0 or later for the Browser pane

```json
{ "disableBrowserExternalNavigation": true }
```

That value must be the JSON boolean, because the string `"true"` is ignored. Don't use a user-level `HKCU` registry value for this. To turn the feature back on, remove the value wherever you set it.